**Skill type names in the Claude SDK beta namespace**

The Claude SDKs expose the Skills API, which manages Agent Skills, through two namespaces: `client.skills` and `client.beta.skills`. The beta namespace used to send the `skills-2025-10-02` header. It stopped doing so in Python SDK 1.2.0, TypeScript SDK 0.122.0, Go SDK 1.68.0, Java SDK 2.59.0, PHP SDK 0.45.0, Ruby SDK 1.67.0, and C# SDK 12.44.0. On those releases and later ones, both namespaces return identical shapes.

What still differs is the naming of types. The beta namespace returns `BetaSkill`, `BetaSkillVersion`, `BetaDeletedSkill`, and `BetaDeletedSkillVersion`. PHP departs from the pattern for two of them, using `SkillVersion` for `BetaSkillVersion` and `DeletedSkillVersion` for `BetaDeletedSkillVersion`.

One name changed its meaning. A Messages request lists the Skills to use inside its `container` parameter, and each entry is a container Skill reference. In the beta Messages types, that reference was once called `BetaSkill`. On the newer releases it is `BetaContainerSkill`, and it keeps the three fields `type`, `skill_id`, and `version`. The name `BetaSkill` now belongs to the Skill resource itself. The beta types therefore line up with the non-beta pair, where `Skill` is the resource and `ContainerSkill` is the reference.

The beta namespace keeps a purpose after this change: it accepts beta names for Skills features that are in beta. The caller supplies them through `betas`, which is spelled `Betas` in C# and Go, `.addBeta()` in Java, and `.add_beta()` in Rust.